An IT administrator wants developers to stop being asked whether Anthropic can look at their Claude Code session transcripts. Her current approach is a wiki note telling everyone to pick "No", which new hires tend to miss.

The question is the transcript-share follow-up, an optional step that can appear after the "How is Claude doing this session?" rating. Claude Code never shows it in three cases: the organization has zero data retention, product feedback is disabled by organization policy, or the environment variable `CLAUDE_CODE_DISABLE_NONESSENTIAL_TRAFFIC` is set. Any one of the three is enough. She can disable product feedback through organization policy or have the variable set in developers' environments, and the wiki note becomes unnecessary. Setting that variable also disables the rating survey itself.